**`workspace.host_paths` and `user.email` in Cowork events**

`workspace.host_paths` is part of the metadata in Cowork's OpenTelemetry monitoring events, and on first-party deployments so is `user.email`. Neither content capture setting controls these two fields: not the **Content capture** checkboxes in **Organization settings > Data and privacy**, and not the `otlpContentCapture` key deployed to users' devices. Monitoring is available on Team and Enterprise plans.